Intercom's Fin AI agent, which is powered by Claude and handles automated customer support at scale, supports over 45 languages. Anthropic's guide "Building effective AI agents" also reports a speed result for it: Fin reduces response times from 30 minutes to seconds. The guide lists Fin among its examples of agents used in customer support and operations.